Names, contact details, payment information and proprietary pricing are the kinds of content a business may not want to leave its walls. Finding them takes a read-through of the document before sharing it with AI, marking each item that should stay inside the business. Claude Academy's AI Fluency for Small Businesses course places this step in its "Decide what to share" exercise, which practices Delegation: determining what data is appropriate to bring to AI and what stays protected.